`MERGE INTO` is the statement that the `sql-queries` skill gives for a Delta Lake upsert in Databricks SQL. The skill is part of the data plugin in Anthropic's knowledge-work-plugins repository. An upsert updates rows that already exist and inserts those that do not. Here the two tables are matched on `id`, with one clause for matched rows and one for unmatched rows.

```sql
-- Merge (upsert)
MERGE INTO target USING source
ON target.id = source.id
WHEN MATCHED THEN UPDATE SET *
WHEN NOT MATCHED THEN INSERT *
```